**Q: So I've got a pile of refactoring chores I'd happily hand off. Should I script something against the Python SDK, or is there a more direct route?**

Claude Code is the more direct route. It is an agentic coding tool, built for delegating coding tasks to Claude. The Anthropic Python SDK, like the other client SDKs, is a general-purpose Messages API client, so a script built on it has to send each request and process each response itself. Claude Code works at a higher level than that: the agent loop, tool execution, and runtime come with it. For coding work you want to delegate, use Claude Code, and keep the Python SDK for cases where your own program calls the Claude API.